# Decision guide: which fix for a policy denial in Claude Code auto mode?

In auto mode, Claude Code sends tool calls through a classifier instead of prompting you for routine permissions. Sometimes that classifier blocks a call you intended and labels it with a broad policy such as `[Unauthorized Access]` or `[Unsanctioned Communication]`. The remedy is always additional context for the classifier, and the right form depends on how far you want the approval to reach.

| Your situation | What to do |
| --- | --- |
| You want this single call to run | Tell Claude to do it, and name both the action and its target |
| The call reaches a destination you trust | Add the destination to `autoMode.environment` |
| The action is routine and should be allowed from now on | Describe it in an `autoMode.allow` entry |

**One call.** A message such as "overwrite `data/seed.json`" states what to do and to which file. It covers that call only.

**A trusted destination.** A package registry is a typical case. By default, the classifier trusts just the working directory and the current repo's configured remotes, so other infrastructure belongs in `autoMode.environment`.

**A routine action.** Write the entry as a description, for example "Deploying `my-app` to staging is allowed". It must go in settings that the classifier reads, which is usually `~/.claude/settings.json`. Put `"$defaults"` in the `allow` list as well if you want to keep the built-in rules.

Both settings-based fixes end with the same step. Once the `environment` or `allow` entry is in place, ask Claude to retry, which makes the classifier check the call again.